**`--aws-sigv4` for Claude on `bedrock-runtime`**

`--aws-sigv4 "aws:amz:us-west-2:bedrock"` is the cURL option that signs a request to Claude on Amazon Bedrock's `bedrock-runtime` endpoint in `us-west-2`. It works with `-u`, which carries the access key and secret, and with the `x-amz-security-token` header for the session token. Model IDs containing a colon need cURL 8.9.0 or later for a correct signature. Claude Opus 5.6, used below, is a Covered Model, so meet its data retention requirement first.

```bash
eval "$(aws configure export-credentials --format env)"

curl https://bedrock-runtime.us-west-2.amazonaws.com/model/global.anthropic.claude-opus-5-6/invoke \
  --aws-sigv4 "aws:amz:us-west-2:bedrock" \
  -u "$AWS_ACCESS_KEY_ID:$AWS_SECRET_ACCESS_KEY" \
  -H "x-amz-security-token: $AWS_SESSION_TOKEN" \
  -H "content-type: application/json" \
  -d '{
    "anthropic_version": "bedrock-2023-05-31",
    "max_tokens": 1024,
    "messages": [{"role": "user", "content": "Hello, world"}]
  }'
```